# Questions and Answers: Zoom Phone User Endpoints

These answers follow the Users tag of the Zoom Phone API, as inventoried in `skills/rest-api/references/phone.md` in the partner-built Zoom plugin of anthropics/knowledge-work-plugins.

**How do I see who the phone users are?**
`GET /phone/users` lists them. Its operation ID is `listPhoneUsers`.

**Can many users be handled in one call?**
Yes, at `/phone/users/batch`. The method sets the action: `POST` batch adds users (`batchAddUsers`), and `PUT` updates multiple users' properties (`updateUsersPropertiesInBatch`).

**Where are a profile, its settings and its policies?**
Each has its own path, and each accepts `GET` to read and `PATCH` to update. The profile is at `/phone/users/{userId}` (`phoneUser`, `updateUserProfile`). Profile settings are at `/phone/users/{userId}/settings` (`phoneUserSettings`, `updateUserSettings`). Policies are at `/phone/users/{userId}/policies/{policyType}` (`GetUserPolicyDetails`, `updateUserPolicy`).

**What changes when `{settingType}` is appended to the settings path?**
The path `/phone/users/{userId}/settings/{settingType}` addresses a user's shared access setting. `addUserSetting` adds one with `POST`, `updateUserSetting` changes one with `PATCH`, and `deleteUserSetting` deletes one with `DELETE`.

**Is a calling plan updated with `PATCH`?**
No, the listed method is `PUT`. Both assignment and update use `/phone/users/{userId}/calling_plans`, with `POST` for `assignCallingPlan` and `PUT` for `updateCallingPlan`. Unassignment, `unassignCallingPlan`, is `DELETE /phone/users/{userId}/calling_plans/{planType}`, which adds the plan type as a final segment.